**How often does a new MCP spec come out, and why do the versions look like dates?**

Model Context Protocol (MCP) specification releases are published every six months, generally on the last Tuesday of March and the last Tuesday of September. Note the word "generally": that is the usual pattern, and release managers publish the exact dates for each release at https://voting.modelcontextprotocol.io/p/releases.

The versions look like dates because they are dates. Each MCP specification version is named by its release date, written in `YYYY-MM-DD` format, so the year, month and day in the version string tell you when that specification was released.